**Q: Is there one exception I can catch for any error type the Python Agent SDK defines, without falling back to a bare `except`?**

Catch `ClaudeSDKError`. It subclasses Python's `Exception` and is the base class for all errors in the Python Agent SDK.

```python
class ClaudeSDKError(Exception):
    """Base error for Claude SDK."""
```

More specific types descend from it. `CLIConnectionError`, raised when the connection to Claude Code fails, and `ProcessError`, raised when the Claude Code process fails, are both direct subclasses. One handler on the base class covers them:

```python
try:
    async for message in query(prompt="Create a Python web server"):
        print(message)
except ClaudeSDKError as e:
    print("SDK error:", e)
```

Run this fragment inside an `async def main()` called with `asyncio.run(main())`.